Explaining the same project again at the start of each new chat is the problem that one Claude marketplace plugin says it removes. Its approach is to keep research, plans and decisions together where any AI assistant is able to read them, and to let users search their workspace for earlier notes, decisions and conversations. The listing for Jetpost calls these two features "Shared AI memory" and "Search your knowledge base."